**Do you need a whole team in Claude Code?**

Passing findings from one Claude Code session you run to another doesn't require a team; the feature for that is cross-session messaging. Delegating work while staying inside one session doesn't require a team either; that is what subagents are for. Both are lighter than agent teams, the experimental, off-by-default feature where a lead coordinates independent teammates, so consider them first.